**What do `tools` and `mcp_servers` look like on a listed agent version?**

*I've worked with the Claude API for a while and need the shapes of these two arrays as `GET /v1/agents/{agent_id}/versions` returns them.*

The example response for List Agent Versions (beta, Managed Agents) shows `tools` holding one toolset of type `agent_toolset_20260401`. It has a `configs` array and a `default_config` with `enabled` and `permission_policy`. The `mcp_servers` entry has a `name`, the type `"url"` and a `url`.

```json
"tools": [
  {
    "configs": [],
    "default_config": {
      "enabled": true,
      "permission_policy": { "type": "always_ask" }
    },
    "type": "agent_toolset_20260401"
  }
],
"mcp_servers": [
  {
    "name": "example-mcp",
    "type": "url",
    "url": "https://example-server.modelcontextprotocol.io/sse"
  }
]
```

Here `configs` is empty, `enabled` is `true`, and the policy type is `always_ask`.